A campground reservation bot has run on the same older Claude model for a long time. Its developer copies the reasoning settings from a newer project, and every call to the Claude API now fails with a 400 `invalid_request_error`:

```text
adaptive thinking is not supported on this model
```

The copied settings ask for adaptive thinking, the kind in which Claude skips thinking on requests that it can answer directly. The bot's model has only extended thinking, and extended thinking is deprecated.

There is a lasting fix and a stopgap. The lasting fix is to move the bot to a model that has adaptive thinking. Until that move happens, use extended thinking on the current model so that bookings keep working. To check a candidate model, read `capabilities.thinking.types` from the Models API, which lists the values that the model accepts.